**I turned off "Respond in all channels" and figured that silences Claude across our Slack. Some channels still get replies. Is it broken?**

It's working as designed. **Respond in all channels**, at the top of the **General** tab on the **Slack** page in Claude Tag admin settings, sets the default for every workspace and channel. Turning it off stops Claude in channels, with an exception: Claude keeps going wherever the channel's own enable switch, or its workspace's, is on. Check **Enable Claude Tag in this channel** and **Enable Claude Tag in this workspace** on those pages. Direct messages from members who have connected a Claude account aren't affected either. This switch appears on the Enterprise plan and in Team organizations whose configuration can't be one on-or-off choice.